**New to this API. When setting up a Slack channel for Claude Tag fails, what should my code look at to know what went wrong?**

Look at `error.details.error_code` in the response body. Set Up Slack Channel (`POST /v1/organizations/claude_tag/slack_channels`), part of the beta Claude Tag API, identifies its own errors by that value, for example `slack_channel_set_up_settings_refused` or `environment_not_found`.

The HTTP status alone is not specific enough, because several codes share a status. Four codes use 403, and two use 404, one of which means the request had already set the channel up. Your handler also needs a fallback branch, since this endpoint, like any method of the Claude API, can return the general HTTP errors in addition to its own listed codes.